**Example approve call with `suppress_notification`**

The approve endpoint of the Claude Enterprise Admin API (public beta, Enterprise plans with usage credits enabled) takes a JSON body with `amount` and, optionally, `suppress_notification`:

```bash
curl -X POST "https://api.anthropic.com/v1/organizations/spend_limit_increase_requests/slir_01AbCdEfGhIjKlMnOpQrSt/approve" \
-H "x-api-key: $ANTHROPIC_ADMIN_KEY" \
-H "content-type: application/json" \
-d '{"amount": "75000", "suppress_notification": true}'
```

This command approves the member's pending spend limit increase request `slir_01AbCdEfGhIjKlMnOpQrSt` and sets their per-user limit to `"75000"`. That value is a string expressed in minor units. Because `suppress_notification` is `true`, Anthropic doesn't email the member about the approval. The key needs the `write:spend_limits` scope.